Mei is a hobbyist programmer starting her first one-click chat button for Anthropic's email-agent demo in the claude-agent-sdk-demos repository. Her new file refers to several type names, and she doesn't know where they come from or what each one is for.

According to the demo's action-creator skill, action templates (the TypeScript files in `agent/custom_scripts/actions/`) always import their types from `"../types"`:

```typescript
import type { ActionTemplate, ActionContext, ActionResult } from "../types";
```

Each name has its own job. `ActionTemplate` is the template metadata and parameter schema, and it types the exported `config`. `ActionContext` is the runtime context with all capabilities, such as email operations and logging. `ActionResult` is the return type of the handler function. All three appear in the file's two exports:

```typescript
export const config: ActionTemplate = { /* ... */ };

export async function handler(
  params: Record<string, any>,
  context: ActionContext
): Promise<ActionResult> { /* ... */ }
```

Putting that import line at the top of Mei's file supplies the names she needs.